We've watched Mercado Libre's Claude Code rollout closely. What's their next target for automation and team structure?

As stated in Anthropic's case study, Mercado Libre's near-term goal was for 90% of its coding to run autonomously, and that figure includes the full pull-request review process. On the team side, the company planned to fold its separate backend, frontend and database roles into one builder role, with agents filling the gaps. Both were plans at the time of the case study, not results it reported as achieved.